A codebase may call the Claude API both while a user waits for an answer and in a job that runs overnight. Merging the timings of the two into one blended number misleads whoever reads it. The remedy is one profile, one ranking of changes and one report for the interactive path, and another set for the nightly job. This is the practice of keeping different kinds of traffic apart, and it applies only where the code has more than one kind.